Affinity mapping, as described in the synthesize-research skill of Anthropic's product-management plugin (GitHub repository anthropics/knowledge-work-plugins), is a collaborative method for grouping research observations. It has five steps. First, capture each distinct observation, quote or data point as a separate note. Second, cluster related notes by similarity. Third, label each cluster with a descriptive name that captures the common thread. Fourth, organize the clusters into higher-level groups if patterns emerge. Fifth, identify themes, which are revealed by the clusters and the relationships between them.